Members can capture their screen, camera and microphone and place the recording in a Motion artifact when the admin setting "Record in Motion" is in force, and the Claude Compliance API exposes this as `artifact_motion_record_enabled`. An artifact's access to connectors appears as `artifact_connectors_enabled`, while its ability to use Claude appears as `ai_powered_artifacts_enabled`. Each true/false flag is read from the organization's effective settings with `GET /v1/compliance/organizations/{organization_id}/settings`.